A new hire at a logistics company tries to switch models in Claude Code and gets a message reading "restricted by your organization's settings". Assuming the menu is broken, she plans to get around it with a command-line flag or an environment variable.

Neither route will help, because the message comes from org-configured model restrictions, which Claude Code 2.1.187 (June 23, 2026) added. The restrictions were applied to four ways of choosing a model: the model picker, the `--model` flag, the `/model` command and the `ANTHROPIC_MODEL` environment variable. The message appears when a restricted model is selected.

Her practical options are to pick a model that her organization has not restricted, or to ask whoever manages the organization's settings about the one she wanted.